**I'm reading Anthropic's Python effort sweep for Claude and there's an `if details else 0` in it. What is that guarding, and which fields is it pulling?**

It guards the lookup of the thinking-token count. In a Claude Messages API response, that count is at `response.usage.output_tokens_details.thinking_tokens`. The example stores `output_tokens_details` in a variable first, and when it is empty, it records thinking as 0 instead of reading an attribute from it:

```python
details = response.usage.output_tokens_details
thinking = details.thinking_tokens if details else 0
output = response.usage.output_tokens
```

Output tokens come from a different place, `response.usage.output_tokens`, which the example reads directly. The sweep sends one prompt at each effort level (the setting for how many tokens Claude spends on a response) and prints both numbers with the elapsed time.